When a parent agent in the Claude Agent SDK delegates work, the only thing that comes back to it is the subagent's final message. Every tool call made along the way, and every result of those calls, remains in the subagent's separate conversation. This holds whether the conversation started fresh, as it normally does, or the subagent is a fork, the exception to the fresh start. The property is known as context isolation.